Next month's budget for a real-estate listing writer is due, and its developer has token counts but no dollar total. The code also never says how hard the model should work, and she wonders what level she is paying for.

On the Messages API, Claude Fable 5.2 runs at `high` effort by default. Its list prices per million tokens are $8 USD for input, $40 USD for output, $0.20 USD for prompt cache reads, $10 USD for 5-minute cache writes, and $16 USD for 1-hour cache writes.

Each response's `usage` fields supply the counts to multiply. Suppose a month shows 2 million input tokens, 50 million cache reads, 4 million 5-minute writes, and 1 million output tokens. That is $16 + $10 + $40 + $40, or $106 USD. These rates belong to Claude Fable 5.2, and cache read prices differ by model.